Tines 3B, Tenable Hexa AI, Tanium Cloud, Runlayer, Rubrik Code Guardian, Doppel, Cyera, CrowdStrike Charlotte AI, Checkmarx, and Chainguard share two traits: each is a software product from an Anthropic partner, and each is Claude-powered. All ten of them are listed together in one place, the Claude Marketplace page called "Agents and products".